A vendor of point-of-sale software resells its maintenance agent to retailers who each reach Claude through a different cloud. Before promising shell automation in every edition, the product lead asks whether any of those routes lacks it or offers it only in an unfinished state.

The bash tool, which lets Claude request shell commands that the application runs, has stable status on every platform it supports. Those are the Claude API, Claude Platform on AWS, Amazon Bedrock, Amazon Bedrock (bedrock-runtime), Microsoft Foundry, Claude Models on Google Cloud (Anthropic managed) and Claude Models on Google Cloud (Google managed). A retailer on any of these seven gets a stable feature. The current tool version is `bash_20250124`, and since it is a client tool, the vendor's application executes the commands in its own bash session.